**Why all three signing forms end up denied**

If `streaming`, `presigned`, and `sigv4a` requests are all set to `deny` in a Claude Code sandbox although the host app meant to configure only one of them, look at the parent settings, the settings supplied by the process that launched Claude Code. For this block, the parent channel may restrict but never loosen, so nothing except `deny` values survives forwarding. Its presence alone forces each of the three request forms to `deny`, whatever it contains. The block responsible is `sigv4` under `sandbox.credentials`.